Two sister companies in a shipping-container leasing group both use Claude in Slack. A developer built a pipeline for the first that installs and refreshes the depot-inventory keys Claude calls, and now plans to reuse it for the second, whose Claude organization stores its data outside the US.

The pipeline won't carry over. It manages credentials on a Claude Tag Bundle, the holder of secrets for outside services, through the Claude Tag API, which is in beta for Claude Enterprise organizations only. Some organizations have restricted changes and can't add or update credentials through that API, and organizations that store data outside the US are among them. Both the install step and the refresh step are affected, since rotating a secret is an update. Data location is one case in that group, so check each organization before reusing the pipeline.